**Is `env: { var: ... }` where I paste the gateway key? I'm new to this settings file.**

That field takes the name of an environment variable, never the key itself. For a gateway that takes one long-lived key under the `gateway` provider, put the key in an environment variable and tell the self-hosted Claude Managed Agents server which variable to read:

```yaml
inference:
  credentials:
    supplier: env
    env: { var: LLM_GATEWAY_KEY }
    send_as: { header: x-api-key }
```

Here `LLM_GATEWAY_KEY` is the variable that holds the key. The `send_as` line names the header that carries the key to the gateway, in this case `x-api-key`. Remove that line and the server sends `Authorization: Bearer <key>` instead.